**Odd one: we're migrating a service from an API key to Workload Identity Federation with Idira SWA. Requests succeed, yet the Authentication events tab in the Claude Console stays empty. Is it lagging?**

An empty tab alongside working replies means the Anthropic SDK authenticated with another credential. It never exchanged the JWT-SVID, the short-lived token from Idira Secure Workload Access, for an Anthropic access token. Since you're migrating, check the workload's environment for leftover credentials. Unset both of these variables and run the call again:

```bash
unset ANTHROPIC_API_KEY ANTHROPIC_AUTH_TOKEN
```

Federation is working when Claude replies and the **Authentication events** tab also shows a successful exchange.